**While writing `AgentCreateParams` I wondered whether async tools get enabled there, next to the toolset. Or is it somewhere else in Claude Managed Agents? Using Rust.**

Enable them when you create the session. In the Anthropic Rust SDK, the setting is the `.async_tools(...)` method on `SessionCreateParams`, and the value that turns it on is `BetaManagedAgentsSessionAsyncToolsParams::enabled()`. Call it after `.build()` and before the parameters go to the beta `create` method:

```rust
use anthropic::types::beta::sessions::{
    BetaManagedAgentsSessionAsyncToolsParams, SessionCreateParams,
};

let params = SessionCreateParams::builder()
    .agent(&agent_id)
    .environment_id(&environment_id)
    .build()
    .async_tools(BetaManagedAgentsSessionAsyncToolsParams::enabled());
let session = client.beta().sessions().create(params).await?;
```

The two IDs refer to your existing agent and environment. A spending cap, if you want one, goes in the same parameters through `.budget(...)`.